**Q: As an admin, can I pre-approve a plugin's MCP tools so Claude Desktop users aren't prompted?**

Within limits. In Claude Desktop v6.28899.2 (2026-11-19), `allow` began removing the prompt for a plugin's MCP server that Claude Code runs. Set it in `managedMcpServers[].toolPolicy` in a `policy-only` entry, or in `orgPluginSettings[].tools[].permission`.

- It works only in Chat and in Cowork's Manually approve mode, scheduled tasks included.
- The plugin must come from `allowedPluginMarketplaces`.
- Use the server's exact name. `allow` then covers that name in every such plugin.
- A `"*"` tool entry also covers write tools.
- A wildcard `ask` or `blocked` outranks `allow`.

Review existing entries, because an `allow` already set takes effect when you update. Other MCP settings can still leave the prompt in place.